**Q: Anthropic gave us a later ZDR date for one model. Can ineligible customers stay in our shared Google Cloud project until then?**

For that model only, you can move their traffic by the later date. For the other models that your terms cover, move it before you accept the Platform Zero Data Retention terms, or right away if you already accepted.

The reason is scope and timing. On Claude Models on Google Cloud (Google managed), zero data retention (ZDR) can cover the whole project, and it can turn on any time after acceptance. The same holds for a whole account on Amazon Bedrock and a whole subscription on Microsoft Foundry, so ineligible end customers already using the covered models there follow the same schedule.